The Trello connector for Claude has eight read tools, each named with the prefix `trelloRead` followed by a kind of Trello object. Its listing in the Claude marketplace names them as follows, covering boards, cards, checklists, the Inbox, lists, members, the Planner and workspaces:

```
trelloReadBoard
trelloReadCard
trelloReadChecklist
trelloReadInbox
trelloReadList
trelloReadMember
trelloReadPlanner
trelloReadWorkspace
```